**Q: I made a brand-new key, and the Claude API immediately gives me a 400 saying it's "not scoped to a workspace". Did I create a broken key?**

That error comes from the key's scope. Your key is scoped to the organization, so it works in several workspaces, and the request didn't include the `anthropic-workspace-id` header to pick one. The API then returns a 400 `invalid_request_error` with this message:

```
This API key is not scoped to a workspace, so this request must include the anthropic-workspace-id header with the ID of the workspace to use. Add the header, or use an API key that is scoped to a workspace.
```

Either fix resolves it: send the header with your workspace's ID, or switch to a key scoped to one workspace.